Claude Platform OAuth, the foundation for Linked billing apps, is prerelease software classed as a Beta Service. Anthropic provides it under your agreement with Anthropic, such as the Commercial Terms of Service, and under the Service Specific Terms. During the beta, its endpoints, parameters and behavior can change. It might not be suitable for production use, which matters when planning to put customers on a Linked billing app.